Claude Opus 5.5, Claude Opus 5.6 and Claude Sonnet 5.6 have thinking (Claude's internal reasoning) active on every Claude API request, whether or not the caller asks for it. A Go developer therefore has two equivalent choices with these models. One is to send the adaptive union, `anthropic.ThinkingConfigParamUnion{OfAdaptive: &adaptive}`, where `adaptive` is an `anthropic.ThinkingConfigAdaptiveParam`. The other is to write nothing for the Anthropic Go SDK field in question, `Thinking` in `anthropic.MessageNewParams`.